Suppose you gave Claude Opus 4.8 web search tools and it leaves them unused. A clear description in the prompt of the reasons to search, along with how to do it, is the recommended response. The approach extends to any scenario needing more tool use: alongside raising the effort parameter (the intelligence versus token spend setting), you can prompt Claude Opus 4.8 directly about when and how its tools should be used.